Writing a small diff viewer for a consulting firm's plugin library, a Python developer needs each build saved on disk as a zip file so the viewer can unpack and compare it. Hand-written HTTP code is unnecessary, because the Anthropic Python SDK wraps the version download of the Plugins API, available to Claude Enterprise organizations. Open the download through `with_streaming_response`, pass the version ID first and `plugin_id` as a keyword, then call `stream_to_file`:

```python
client = anthropic.Anthropic()

plugin_id = "plugin_01Hq3vX8kZcN2mB7pR4tY9wL"
version_id = "pluginver_01Km7tL4pR9xF5sU2zV3jP6q"

with client.organization.plugins.versions.with_streaming_response.download(
    version_id,
    plugin_id=plugin_id,
) as response:
    response.stream_to_file(f"{plugin_id}_{version_id}.zip")
```

What lands on disk is the version's stored `.zip` archive. The request needs an Enterprise Admin API key with the `read:plugins` scope, and `version_id` has to be a real version ID, since this endpoint does not take `latest`.